A data scientist on Windows connects Claude Desktop to a research cluster and now approves two phone prompts where he remembered one. A colleague was refused outright on a server that caps how many logins each user may hold.

Both symptoms trace to Claude Desktop v4.16336.0 (2026-11-03). In third-party (3P) deployments, it changed SSH from Windows over OpenSSH so that each connection signs in at least twice and keeps those sign-ins open. A one-time code or push is asked at each sign-in, which accounts for the extra prompt.

For the colleague, the server's administrator has to make sure that the per-user login limit leaves room for at least two open sign-ins per connection. For hosts that use passwords, the sign-in dialog offers Remember password, an option that can be turned off.